**Q: After I rewind in Claude Code, do I have to retype the prompt I went back to?**

Usually not. If you restore the conversation from the rewind menu (opened with `/rewind`), or choose **Summarize from here**, Claude Code places the selected message's original prompt back in the input field. You can send it again unchanged or edit it first.

**Summarize up to here** behaves differently. It compresses the earlier part of the conversation and keeps the later messages, so you land at the end of the conversation and the input field is empty, ready for a new prompt.